An airline-crew rostering team deploys self-hosted Claude Managed Agents on Kubernetes and wants model calls to go to its cloud provider. An engineer is about to fork the server chart so that he can inject cloud variables into the pods.

The chart deliberately leaves another route open: it passes no AWS, Google Cloud, or Azure variables, and the server uses the cloud's workload identity, an identity tied to a Kubernetes service account. The setup has two steps:

1. Create a service account that carries your cloud's workload identity annotation. The chart's `values.yaml` tells you which annotation that is.
2. Put that account's name in `server.serviceAccountName`.

Clusters on Azure Kubernetes Service need a third step, which is setting `server.azureWorkloadIdentity` to `true`.